"Export all users" is a button on the "Leaderboard" chart of the Claude Code analytics dashboard for Claude for Teams and Claude for Enterprise. Clicking it downloads contribution data for all users as a CSV file, even though the chart displays only the top 10 users. The Leaderboard chart appears when contribution metrics, a public beta feature that uses GitHub integration, are enabled.